**One of our services uses Managed Agents and another calls the Messages API directly. Only the second one needed compaction config. Did we miss a setting on the first?**

Nothing is missing, because the two products handle compaction differently. Compaction means replacing older conversation content with a summary. In Managed Agents it is always on, and it compacts the session's conversation history so that it fits the context window.

The Messages API is opt-in. It compacts at a token threshold only when a request includes a `compact_20260112` edit in `context_management.edits`, sent with the beta header `compact-2026-01-12`. Once opted in, compaction starts at 150,000 input tokens by default. So your Messages API service needs the edit on its requests, while your Managed Agents sessions already compact.